**Flagging numbers that rest on few passes**

Not every figure in a Claude API latency report has equal backing, and the wording shows which are weaker. Take an also-ran configuration of model, effort and thinking that was measured in a single pass over the eval: it may stay that way, and its numbers are marked indicative. Now take one of the two chosen results that fell short of its three full passes: it is still reported, but as provisional. A measured latency search uses the first label for non-results and the second for results.